For Honeycomb users who want Claude's help investigating production issues, writing queries, working with SLOs, adding OpenTelemetry instrumentation or migrating away from Beelines, the Claude plugin marketplace on claude.com has a matching entry. That entry is the plugin named Honeycomb, a package of observability skills, agents and workflows built as a complement to the Honeycomb MCP server.